**My manager asked what skills add to an agent, in two or three sentences. How would you put it?**

In Claude Managed Agents, where they are a beta feature, skills are reusable, filesystem-based resources that hold domain-specific expertise: workflows, context, and best practices. Giving them to a general-purpose agent lets it work as a specialist in that domain.

If your manager asks how they get used, the answer is the same for all skills, whether pre-built by Anthropic or custom-written by your team: the agent uses a skill automatically when it is relevant to the task. An agent equipped with the pre-built Excel skill (`xlsx`), for instance, draws on it when the work involves a spreadsheet. Each skill does consume a modest amount of the session's context window.